**`#parse` on `Anthropic::BaseTool`**

`#parse` is a method that a subclass of `Anthropic::BaseTool`, the tool base class in the Anthropic Ruby SDK, can override. It pre-processes the tool call arguments prior to `#call`, the method that implements the tool. Overriding it is optional. The version shown here returns its value unchanged, and `CalculatorInput` is an `Anthropic::BaseModel` with `lhs`, `rhs` and `operator` fields.

```ruby
class Calculator < Anthropic::BaseTool
  doc "i am a calculator and i am good at math"
  input_schema CalculatorInput

  def parse(value) = value

  def call(expr)
    expr.lhs.public_send(expr.operator, expr.rhs)
  end
end
```